**Leading control characters: the "both wrong" verdict**

The run1-toml difference report in Anthropic's `code-migration-kit-with-claude-code` repository ruled "both wrong" on a leading control character passed to `_dump_str` in toml 0.10.2:

```
Python:         _dump_str('\x01')  →  IndexError
Translation A:  "01xundefined"
```

Translation A, the rulebook-guided TypeScript port, returned that text silently because JavaScript's out-of-bounds `parts[1]` yields `undefined`. Translation B, the scratch port, returned valid output and so intentionally diverged from the parity baseline. The rulebook had no rule covering Python's IndexError-raising index access versus JavaScript's silent `undefined`, and that gap let A's defect pass tsc, the TypeScript compiler, unflagged. It led to Amendment 2.